`oci://us-docker.pkg.dev/anthropic-public-registry/sandboxes/charts/cma-sandboxes` is the OCI address of the Helm chart that runs Claude Managed Agents (beta) sandboxes on Kubernetes. Install it with your values file:

```bash
helm install cma \
  oci://us-docker.pkg.dev/anthropic-public-registry/sandboxes/charts/cma-sandboxes \
  --version 0.1.2 \
  --namespace cma \
  -f cma-values.yaml \
  --wait
```

Run the preflight check from the install guide on GitHub afterward. Removal needs care: `helm uninstall` alone deletes the network policies and leaves sandboxes running without them. Stop the dispatcher and delete the sandboxes beforehand, in the order the guide's Removal section gives.